A developer whose team reaches Claude through Google Cloud's Vertex AI, and who wants structured lessons for that route, can find them in Claude Academy. One lesson there deals with getting Vertex AI ready and carries the title "Vertex AI Setup". That lesson belongs to the course called "Claude on Google Cloud".